`cache_read_input_tokens` and `cache_creation_input_tokens` are `usage` fields to include when a Claude API conversation uses prompt caching and you're estimating the next request's size for on-demand compaction (beta `compact-2026-09-04`). The base estimate is `input_tokens` plus `output_tokens` from the latest response. Under caching, `input_tokens` covers only what follows the last cache breakpoint, so the two cache fields supply the rest. Sending the same messages to the token counting endpoint is an alternative.

```text
next request ≈ input_tokens + output_tokens
             + cache_read_input_tokens + cache_creation_input_tokens
```